**Q: We're moving some existing Claude Messages API calls into batches for the discount. What do I have to strip from the request bodies first?**

The Message Batches API runs Messages API requests asynchronously and accepts most of their features, with a short list of exclusions. A request inside a batch can't set any of these:

- `stream`
- `speed`
- `fallbacks`
- `max_tokens: 0`

Async tools are also unavailable in a batch. That rules out the wait tool and the `status` field on a `tool_result`. Tools in general remain supported, along with vision and caching. Note that `max_tokens` itself is fine, for example `max_tokens=16000`; the value 0 is what's excluded. A call that depends on one of the excluded settings can't go into a batch as written.